A training coordinator browsing an open-source repository for real outage stories to use in a workshop finds a chat thread with names, timestamps and a 9% drop in executed tests. She wonders whether she can present it as something that happened.

She cannot. The thread is `test-fixtures/corpus/threads/INC-2005.md` in the On-Call Kit, Anthropic's reference implementation for putting Claude in an incident channel, published on GitHub as anthropics/oncall-kit. The kit includes fictional incident threads as test fixtures, and this one says so in its heading:

```
# INC-2005 — 2026-05-26 (FICTIONAL — test fixture)
```

Jordan Lee, Priya Shah and Dan Kovac are invented participants. The 2026-05-26 date, the 9% figure and the 58 minutes to resolution are made up too. The coordinator can use the thread as a scenario if she labels it as fiction.